**Four of nine wins came from posture**

A general stance of "translating, not improving", stated in rulebook section S0, accounted for four of the nine verdicts the migration rulebook won; no specific written rule decided those four. The two native-right rows, where the independently written port prevailed, and the single both-wrong row all concerned questions on which the rulebook had nothing to say. Three rows, numbered 5, 7 and 10, were still rated decisive and backed by evidence. These judgments belong to the run1-toml difference report on porting toml 0.10.2's `encoder.py` to TypeScript, in Anthropic's code-migration-kit-with-claude-code repository.